A team moving a long-running chat application from the Google managed version of Claude Models on Google Cloud to the Anthropic managed version, or to Microsoft Foundry hosted on Anthropic, keeps the same model choices for application-triggered summaries. Those three platforms support an identical set of models for this capability, which is called on-demand compaction. It remains a beta feature of the Messages API on each of them, so requests that ask for a summary carry the `compact-2026-09-04` beta header.